**At what point do I have to decide whether a Claude Managed Agents session gets a spend ceiling?**

Decide at creation. The `budget` field is optional, but the create call is the only place to introduce it. If a session starts without one, a later attempt to add a budget returns a 400.

The reverse direction is just as strict. You can remove a budget from a session that has one, but removal is one-way: that session can never be given a budget again. So when a session needs more room and should still have a hard ceiling, change the cap rather than removing it. The new cap may be higher or lower than the old one, provided it is strictly greater than the list cost (consumption priced at public list rates) already used.